**Q: `.AsAny()` shows up all over Claude examples in Go. What is it for, and what types come out of it?**

In the Anthropic Go SDK, some values can be one of several variants, and `.AsAny()` yields the concrete one for a type assertion or type switch. Three common places to call it:

- A block of `message.Content` resolves to types such as `anthropic.TextBlock` (field `Text`) or `anthropic.ToolUseBlock` (fields `Name` and `Input`).
- A stream event resolves to types such as `anthropic.ContentBlockDeltaEvent`.
- That event's `Delta` resolves to types such as `anthropic.TextDelta` (field `Text`).

```go
for _, block := range message.Content {
	switch block := block.AsAny().(type) {
	case anthropic.TextBlock:
		println(block.Text)
	case anthropic.ToolUseBlock:
		println(block.Name)
	}
}
```

For a single type, an assertion is enough: `block.AsAny().(anthropic.TextBlock)`.